**`GetAudioRawdataHelper()` in the Zoom Meeting SDK for Linux**

`GetAudioRawdataHelper()` returns the `IZoomSDKAudioRawDataHelper*` through which a C++ app built on the Zoom Meeting SDK for Linux subscribes to raw meeting audio. The Linux guide in the Zoom plugin for Claude (partner-built, in `anthropics/knowledge-work-plugins`) calls it after the app has joined a meeting. The app includes `rawdata/rawdata_audio_helper_interface.h`, defines a subclass of `IZoomSDKAudioRawDataDelegate` to receive the audio, and passes an instance of it to `subscribe`.

```cpp
#include "rawdata/rawdata_audio_helper_interface.h"

class ZoomSDKAudioRawData : public IZoomSDKAudioRawDataDelegate {
public:
    void onMixedAudioRawDataReceived(AudioRawData* data) override {
        pcmFile.write((char*)data->GetBuffer(), data->GetBufferLen());
    }
    void onOneWayAudioRawDataReceived(AudioRawData* data, uint32_t node_id) override {
    }
};

// Subscribe after joining
IZoomSDKAudioRawDataHelper* audioHelper = GetAudioRawdataHelper();
audioHelper->subscribe(new ZoomSDKAudioRawData());
```